Inspecting raw Claude API responses from her recipe-costing agent, a developer finds `thinking` blocks with no text sitting between the tool calls. Her web client ignores them and draws only `text` blocks, so chefs see nothing for long stretches while Claude Fable 5.2 prices ingredients.

On Claude Fable 5.2, the updates written between tool calls, which say what the model found and what it is doing next, are returned as progress-update `thinking` blocks. Their text is blank because `thinking.display` defaults to `"omitted"`. A client limited to `text` blocks can consequently look silent through a long agentic turn.

Two changes are needed. She sets `display` to `"updates"` (beta, with the `thinking-display-updates-2026-08-18` header) or to `"summarized"`, and she updates the client to render `thinking` blocks that contain text.